Five years of validity doesn't give you five full years of use from a certificate authority (CA) that you generated for a Claude Enterprise MCP tunnel. The replacement has to happen earlier, with more than 90 days left before the CA expires. A CA with 120 days remaining is still within that window, and one with 60 days remaining is past it. The 5-year lifetime comes from `-days 1825` in the `openssl req -x509` command, and the schedule belongs to the "Your own CA" certificate option.